An infrastructure administrator, Fatima, runs an internal web service that reviews Claude Code's tool calls. The service sometimes restarts, and a proxy in front of it occasionally answers with an HTML page. She wants calls to stop in those moments instead of slipping past.

Claude Code reaches her service through an HTTP hook, which sends the event's JSON as a POST request body. Adding `"onFailure": "block"` to that hook (Claude Code v2.1.295 or later) makes a failure block the action, so on `PreToolUse` the tool call is refused. An HTTP hook counts as failed when the connection fails, when the response status isn't 2xx, or when a 2xx body is neither empty nor a JSON object.

The HTML page is therefore a failure even with status 200. The service's normal answers must be a 2xx status with an empty body or a JSON object.